A support technician for a webinar software vendor receives a log line that shows only a small number after a failed small-group action. She needs to know what the number means before replying to the customer.

The Zoom Windows Meeting SDK defines breakout room (BO) error codes under the name `BOControllerError`. The first four are:

| Code | Name | Meaning |
|---|---|---|
| 0 | `BOControllerError_NULL_POINTER` | The BO controller is null; the SDK is not initialized |
| 1 | `BOControllerError_WRONG_CURRENT_STATUS` | The current status is incorrect |
| 2 | `BOControllerError_TOKEN_NOT_READY` | The token is not ready |
| 3 | `BOControllerError_NO_PRIVILEGE` | There is no privilege to perform the action |

Code 0 is itself an error in this list, so a logged 0 points her to SDK initialization. A 1 points to the current status, a 2 to a token that is not yet ready, and a 3 to an action attempted without the privilege for it.